**Does Claude for PowerPoint respect corporate templates?**

According to Anthropic, it has improved at this. On December 16, 2026, the company said that Claude for PowerPoint, its add-in for Microsoft PowerPoint, had become better at following a company's templates.

Anthropic named a second improvement alongside that one: the add-in was also better at choosing charts that make sense for the data being presented. Both claims are Anthropic's own description of the update to deck building, which it published in the post "Advancing Claude for Microsoft 365."